**Beginner question: I keep seeing strings like `thinking-display-titles-2026-12-01` in Claude examples. What are they for?**

That string is a beta header value. On the Claude API, beta headers open up experimental features and new model capabilities ahead of their arrival in the standard API.

This particular one enables thinking titles, short status lines streamed on the Messages API that say what Claude is working on while it thinks. In the Python SDK, you pass it to `client.beta.messages.stream` as a list:

```python
betas=["thinking-display-titles-2026-12-01"]
```

Titles are in beta on select models, such as `claude-opus-5-6`. Setting `thinking.display` to `"titles"` with this header missing results in a 400 error.